**Which Python SDK release covers telemetry destinations**

Working with telemetry destinations through the Admin API, and calling an endpoint that tests a destination, both became possible in the Anthropic Python SDK on 2026-10-14. That date also brought the `organization_type_not_supported` error for listing spend limits and `execution_identity` for Managed Agents agents. The release that contained these changes was version 1.14.0.